Inference hooks was presented by Anthropic as an answer to a requirement from security teams: every channel through which employees can move sensitive data has to pass through an inspection point that the team controls. Before the feature launched in beta for Claude Enterprise on August 5, 2026, native inline enforcement existed only through Claude Code's client-side hooks. Anthropic said inference hooks closes that gap.